`incident-sitrep`, `incident-postmortem` and `oncall-handoff` are three skills of the claude-tag-oncall plugin for @Claude in Slack, each with its own moment. `incident-sitrep` is invoked in the incident channel while the incident is live: "@Claude sitrep", "@Claude where are we?", "@Claude catch me up" or "@Claude write a customer-facing update". `incident-postmortem` is invoked in the incident channel once it is mitigated, with "@Claude write up this incident" or "@Claude write the postmortem". `oncall-handoff` usually runs on a schedule at rotation change, or by hand with "@Claude run the handoff".